A developer looking for the call that lists an RBAC Group's members will find it among the beta organization endpoints of the Claude API reference, under the name List RBAC Group Members. Only Claude Enterprise organizations have access to it. Every member record that comes back from this call shares one type, and its name begins with "Beta": `BetaRBACGroupMember`.